**Comparison: Request Size Limits on the Native Claude API and Other Platforms**

The largest request that Anthropic's Messages API and Token Counting API accept depends on the platform that receives it. Anthropic's increase to 128 MB covers the native Claude API. Other platforms, such as Amazon Bedrock and Microsoft Foundry, keep their original limits.

| Platform | Request size limit | Status |
|---|---|---|
| Native Claude API | 128 MB | Raised from 32 MB |
| Microsoft Foundry | 32 MB | Original limit kept |
| Amazon Bedrock | 20 MB | Original limit kept |

Amazon Bedrock and Microsoft Foundry mark the two ends of the range for the other platforms: 20 MB at the low end and 32 MB at the high end. Microsoft Foundry's figure equals the limit that the native Claude API had before the increase.

This split matters for the benefit that Anthropic describes. According to Anthropic, the larger limit makes it less likely that long agent conversations, or requests holding many images or documents, will need trimming before they are sent. Because the higher ceiling belongs to the native Claude API, a team working on Amazon Bedrock or Microsoft Foundry has the same room as before, and a request too large for those platforms still has to be cut down to fit.